Five minutes and one hour are the two cache lifetimes available for the advisor model's own prompt in the Claude API's beta advisor tool, which lets an executor model consult a stronger model for planning. They are written as `"5m"`, the default, and `"1h"` in a `ttl` key. The object holding that key is shaped like a cache breakpoint and goes in the tool definition's optional `caching` field. This definition picks one hour:

```json
{
  "type": "advisor_20260301",
  "name": "advisor",
  "model": "claude-opus-5-5",
  "caching": {"type": "ephemeral", "ttl": "1h"}
}
```